**Running a large migration or a whole-codebase audit in Claude Code**

Some jobs, like auditing an entire codebase or carrying out a big migration, call for many subagents working at the same time. Claude Code handles this by having Claude write a script tailored to the task you describe. That script launches the subagents and proceeds in the background while you continue with other work. The name for such a script is a dynamic workflow.